**Worked example: one incident ID, two search methods**

The Claude Academy course "Claude with Amazon Bedrock" tests a retrieval-augmented generation (RAG) pipeline with a search for the incident ID "INC-2023-Q4-011". The document has parts titled Cybersecurity, Software Engineering and Financial Analysis, among the text to be searched. The wanted results are Cybersecurity and Software Engineering.

**Attempt 1: semantic search.** This method matches on meaning with embeddings. It returned Cybersecurity and Financial Analysis. The outcome is typical of a risk with specific identifiers: semantic search may bring back text that seems similar but lacks the needed information, even when the exact term occurs multiple times in the relevant places.

**Attempt 2: BM25.** BM25 (Best Match 25) is a lexical algorithm, so it works from exact keywords. The short query "a INC-2023-Q4-011" shows its four steps.

First, tokenizing splits the query into the terms "a" and "INC-2023-Q4-011". Second, BM25 counts how often each term appears across all documents. Third, it weights the terms by rarity, giving higher importance scores to the less frequent ones:

| Term | Frequency | Importance |
|---|---|---|
| a | 5 | Low |
| INC-2023-Q4-011 | 1 | High |

Fourth, it scores the documents by finding chunks with more instances of the higher-weighted terms. The ID is the high-importance term here, so chunks that contain it are favored. Rare terms of this kind matter much more to relevance under BM25 than common words such as "a" or "the".